Enterprise Frontier Safeguards (EFS) is a beta feature that an organization on Claude Models on Google Cloud (Anthropic managed) turns on one workspace at a time. Once it is on for a workspace, it covers every request sent there, whichever model handles it. An organization that wants EFS on only part of its traffic splits that traffic across separate workspaces. The Default Workspace is excluded and can't use EFS.